Deleting a custom widget in Claude for iOS is the way to take back its access to websites or to location. There is also a system setting for location: turning off location for Claude in iOS Settings stops new location readings. Custom widgets are the Home Screen widgets that Claude makes in a chat, in beta on the Pro, Max, and Ultra plans.